1:1 prep is the single-rep report in the Common Room plugin's manager-report skill. It sets the rep's numbers beside their previous period and gives the trend over the last 8 weeks in one line, with missing weeks filled with 0. Top plays come from `records` by `["segment"]` with `repMetrics: ["recordsActioned"]` over the last 4 weeks. The output also holds five recent actions, whichever coaching flags apply, and 2–3 talking points drawn from the numbers.